A knowledge base that grows as an agent works, a project whose context survives from session to session, and new tasks that benefit from earlier decisions, feedback and interactions all share one requirement: information has to persist across conversations. For developers on the Claude API using Claude 4 or later models, the feature that fits these needs is the memory tool, in which Claude requests file operations and the application carries them out.